A platform engineer has cloned Anthropic's On-Call Kit to evaluate it and comes across a chat log describing a broken CI pipeline, with named engineers and timestamps. Before showing the repository to her team, she wants to know whether this is a record of a real outage.

It is not. The repository `anthropics/oncall-kit` includes fictional incident threads as test fixtures, kept in this directory:

```
test-fixtures/corpus/threads/
```

One example is `INC-2001.md`, a made-up CI on-call chat thread. Its heading labels it as invented:

```
# INC-2001 — 2026-05-04 (FICTIONAL — test fixture)
```

The date, the participants (Jordan Lee and Priya Shah) and the incident itself are all part of the fixture. The On-Call Kit is a reference implementation, and its README states that it is not maintained and not accepting contributions.